A crypto payments company's bookkeeper holds a spreadsheet with several on-chain wallets and a couple of exchange accounts, and he asks what the very first piece of work is once a new account setup begins.

In the `tres-onboarding` skill of the TRES Finance plugin for Claude Code, Step 1 is Upload Wallets. Claude invokes the `tres-wallets-upload` skill, which guides the user through adding on-chain wallets and/or exchange accounts into TRES. Both kinds of account on his spreadsheet fit this step.

Once the wallets are created, the skill tells Claude to confirm the count and proceed, which lets him compare the number against his spreadsheet. The suggested transition line is: "Wallets are uploaded. Next, we'll collect on-chain data for them." Step 2, data collection, works on the wallets uploaded here.